**Q: I'm fairly new to all this and don't want to get stuck in the first ten minutes. What do I need installed before starting the Deal Desk workshop?**

Anthropic's Deal Desk workshop, which builds an app on the Claude Managed Agents API, has four prerequisites. The first is an Anthropic API key, and it must have the Managed Agents beta enabled. The second is the `ant` CLI, a command-line tool, which on macOS is installed with:

```bash
brew install anthropics/tap/ant
```

Linux and other platforms are covered by the quickstart that the workshop links to. The remaining two tools are bun, which installs and runs the app, and `jq`.